**I assumed per-call prompts in Code Mode only follow repeated classifier blocks. I've had no blocks, just an `ask` rule. Is this a bug?**

No. Repeated blocks from auto mode's classifier are only one route to those prompts. Code Mode is the experimental Claude Code feature where Claude writes JavaScript to make tool calls. In auto mode, you can also be asked about individual calls when you approved the code because of an `ask` rule, or because of a `PreToolUse` hook on `REPL`. In either case the questions can concern tool calls in the code you just approved, as well as calls in earlier code that hasn't finished running.